**`host.mcp(...)` calls inside `repl` input**

`host.mcp("<server>", "<tool>", ...)` is an example of how a connector (MCP server) call looks in a Claude Science transcript from the Claude Enterprise Compliance API. Claude Science makes such calls from code run through its `repl` tool, so they sit within the `input` of a `repl` `tool_use` block and no block bears a connector's name. The matching `tool_result` contains connector output only where the code printed it. Monitoring means parsing `input` and matching on the code. Send `tool_use_input_max_bytes=-1` so the 10,000-byte default doesn't cut long code before the call.